Anthropic's Compliance API (`GET /v1/compliance/activities`) shows what an update to a Claude Desktop deployment configuration touched without including the configuration content itself. A reader learns the provider, status and version that resulted from the update. The reader also sees which endpoint settings changed along with their old and new host names, which settings that run or read something on members' machines changed, and which provider, project, account or client settings that are not URLs changed. All of this comes in the activity of type `claude_desktop_deployment_configuration_updated`.